**Doesn't updating a Claude custom skill give it a brand-new skill ID? I assumed I'd have to swap IDs everywhere in my code after each change.**

No. When you create a new version of a custom skill, the skill ID stays the same. The update receives a separate version ID, and that version ID is what tracks the change. In the Anthropic Python SDK, you pass the existing skill ID to `client.skills.versions.create` and read the new version ID from the returned object's `id`.

The Financial Analyzer skill in the Claude Cookbook's custom skills notebook illustrates this. Its initial version has benchmarks for tech, retail, financial and manufacturing companies. The second version adds healthcare benchmarks, and the notebook keeps using the same `financial_skill_id` afterward.